Marta runs IT for an engineering firm on Claude Enterprise. Staff keep asking for the same connector, and she has been collecting their names in a spreadsheet from hallway conversations. She wants a reliable list of who asked and in what order.

The Claude API can give her that list through the List Connector Request Requesters endpoint:

```
GET /v1/organizations/connector_requests/{directory_connector_id}/requesters
```

It takes one directory connector, meaning a listing in the connector directory, and returns the members who asked for it. Each request is its own entry, and the newest come first.

The endpoint is part of the Connectors API, which is in beta and open to Claude Enterprise organizations only. Marta's firm qualifies. A Claude Platform (Claude Console) organization could not use it, and neither could an organization with HIPAA readiness enabled.